Authenticating the outbound connection and completing the inner TLS handshake are separate jobs in an MCP tunnel on Claude Platform, which is in research preview. The first falls to the connector cloudflared as it dials out of your network, and the second falls to Anthropic's routing proxy as it answers Anthropic's back end. Each job has its own runtime credential. The first uses the tunnel token, and the second uses a server certificate whose signing CA has been registered on the tunnel.